**Comparison: where Claude Duet's safeguards come from**

Claude Duet is Anthropic's proactive agent app, which can read email and send messages for its user. Anthropic says it draws on years of security, safety, and privacy work on agents. Several of its protections come from other Anthropic work, and one was released with the app.

| Concern | Protection | Origin |
|---|---|---|
| Overall agent conduct | Framework for trustworthy agents | Anthropic's framework, which also guides agents like Claude Code and Claude in Chrome |
| Credentials | Claude Duet never directly sees passwords or sign-in tokens | The design used for Claude Managed Agents |
| Steps the user didn't ask for | The auto mode classifier approves actions | The same safeguard that protects Claude and Claude Code |
| Hidden instructions and prompt injection | Defenses against both | Anthropic's browser-use research |
| Leaks of sensitive information | A dedicated classifier and safety system prompt that check each message | New, released with Claude Duet |

On hidden instructions and prompt injection, Anthropic adds that its models and safeguards also cover the risk more broadly. The company's reason for the new classifier and prompt is that an agent handling someone's email and messages is constantly deciding where information should go.

Anthropic also runs adversarial tests on Claude Duet's security infrastructure. Red teams and an external firm penetration tested the app, and Anthropic's public bug bounty program covers it.